The Gusto plugin for Claude offers six contractor tools for use with a connected Gusto account. By name they form three pairs, each with one `list_` tool and one `get_` tool:

- Contractors: `list_contractors` and `get_contractor`
- Contractor payments: `list_contractor_payments` and `get_contractor_payment`
- Contractor payment groups: `list_contractor_payment_groups` and `get_contractor_payment_group`

Gusto's page in the Claude marketplace shows all six among the plugin's tools.